**Q: I'm trying to upload the single-cell-rna-qc skill in Claude.ai, but I can't find skills anywhere, let alone an Add button. What am I missing?**

Check the code execution setting. If you're an individual Claude user and you don't see skills or the Add option, search Settings for "Code execution" and make sure it's on. If your account is on a Team or Enterprise plan, contact your team admin instead. Once skills and Add are visible, you can finish installing single-cell-rna-qc, the skill for quality control on single-cell RNA-seq data: open skills in Claude, select Add, choose the upload option, and select the skill zip file.